**How to start using Claude in a FedRAMP High or IL2 environment on Google Cloud**

These steps come from Anthropic's announcement of April 2, 2025. They apply to federal agency employees and contractors who want Claude in an environment authorized for FedRAMP High, under the Federal Risk and Authorization Management Program, or for Department of Defense Impact Level 2 (IL2).

1. **Prepare the environment.** Set up a Google Cloud environment with Assured Workloads configured for FedRAMP High or IL2. Assured Workloads is the Google Cloud offering through which federal employees and contractors reach Claude on Vertex AI, and it provides enhanced security and compliance controls designed for government workloads.
2. **Open the models.** Access Claude through the Vertex AI Model Garden. Anthropic said at the time that agencies could use the complete Claude model family. That included Claude 3.7 Sonnet, which the company described on that date as "our most intelligent model to date."
3. **Build.** Begin building with Claude by using the Vertex AI API endpoints.

None of the three steps involves provisioning servers for the models. Claude on Vertex AI is offered as fully managed and serverless models delivered as APIs, which removes the need for an agency to provision or manage infrastructure.